Claude Tag is the form of Claude that a team uses inside its own channels and threads. A person works with it by writing to it the same way they would write to a teammate. Knowledge workers who have access to Claude Tag in a channel can hand it work there, check the results it produces, and make it more useful for the team over time.